Message Batches API milestones span the last quarter of 2024. This part of the Claude API handles large batches of messages asynchronously and was priced at 50 percent of the standard API cost. Its beta began on October 8, 2024. On December 17, 2024, it became usable without a beta header, and two days later, on December 19, 2024, Anthropic added a delete endpoint to it.